How does a session know which call a late-arriving result answers, and whether the tool worked? In Claude Managed Agents (beta, header `managed-agents-2026-04-01`), the client saves `event.id` from the `agent.custom_tool_use` event when the call appears on the stream. When the tool is done, the client puts that value in `custom_tool_use_id` on a `user.custom_tool_result` event. Success or failure travels in the boolean `is_error`, which Python code sets to `True` for a failed run and `False` for a good one.